**Credential revocation as the closing stage of an MCP tunnel correction**

The setup component of a Claude Enterprise MCP tunnel stores the tunnel domain and ID at its first run. When either value is wrong, the repair runs in a fixed order: edit the value, get credentials for the correct tunnel where they are needed, deploy the correct value, and finally revoke the unused credentials. Those leftovers can sit in two places. Setup tokens obtained during the repair belong to the correct tunnel. Tokens and a certificate authority (CA) may also remain on another tunnel, called the wrong tunnel.

Cleanup on the correct tunnel is unconditional. An Owner, meaning a person with the Owner or Primary Owner role, opens the tunnel's page from **Organization settings > Tunnels** in claude.ai. Under **Setup tokens**, the Owner revokes each setup token that was obtained for that tunnel, unless it is already revoked. A Helm install also deletes any `tunnel-setup` Secret.

Cleanup on the wrong tunnel is conditional. It has two steps, comparing CA fingerprints and then revoking credentials there, and both are skipped unless another tunnel is involved. Any one of three circumstances makes a tunnel involved:

- The install, or a host added to it, used that tunnel's ID or tokens.
- Setup ran for that tunnel.
- That tunnel lists the install's CA.

A mistyped domain that meets none of the three leaves no wrong tunnel to clean up, although the setup token step still applies.

A research preview tunnel shows a **Beta** badge or **Beta token** on its page, or has no **Connect tokens** section. For such a tunnel, this procedure applies only on release 3.0.0 or later.